The Roam Research connector leaves access decisions to the user. A person connecting Claude to Roam Research, the outliner-based note-taking tool, chooses which graphs to connect and sets the access level that each graph gets. Neither choice is permanent: the user can adjust a graph's access, or disconnect that graph from Claude, at any time.